A job queue at an online auction house replays failed tasks hours later. One task sets `output_tokens_per_minute` on the workspace that writes lot descriptions, and its replay wipes out a lower value that an on-call engineer had entered in the Claude Console in the meantime.

Both halves of this follow from how the Set Workspace Rate Limits endpoint of Claude's Rate Limits API works. Every entry in `limits` sets an absolute value or clears the override with `null`, so repeating a request is safe and nothing accumulates. A resend does overwrite whatever someone else changed in between on the limiter types that it names, while unnamed types keep their current values. The queue should name only the types that it manages and read the current limits before a late replay. The endpoint needs Admin API credentials and isn't available on Claude Platform on AWS.